**Q: I'm tuning prompt wording in the Claude Agent SDK and I'm tired of starting a fresh session for every tweak. Can a resumed session pick up my edits?**

Set `snapshot` to false on the object form of the system prompt. That turns off recording (the default reuse of the prompt from the session's first request), so Claude Code rebuilds the prompt on every request.

```typescript
systemPrompt: {
  type: "preset",
  preset: "claude_code",
  append: "Label issues by component and severity.",
  snapshot: false
}
```

The field is available on the preset and custom forms of `systemPrompt` in TypeScript and `system_prompt` in Python. It requires `@anthropic-ai/claude-agent-sdk` v0.3.257 or later, or `claude-agent-sdk` v0.2.153 or later. Before Claude Code v2.1.268, it had no effect in sessions that don't fetch feature flags. Keep recording on in production.